Someone who has a trading idea in ordinary words and wants to test it on real market data can do so from Claude with a marketplace plugin built for that job. The plugin runs a backtest of the plain English strategy and returns a report that is graded and marked with honesty flags, which are cautions about the run. Its name in the Claude marketplace is TextToQuant.